**Q: When I use the access-policies command in the claude-for-msft-365-install plugin, what happens after the rules are written? Does it go straight to producing the manifest?**

No, there is a review first. In the command's last step, "Validate and hand off", Claude is told to read the finished `access_policies` array back to the admin as a table before it generates anything. The table shows each statement's effect, action, resource and identifiers. `access_policies` is the JSON list of allow/deny statements that decides which features of the Claude Office add-in are available and under what conditions. After the read-back, Claude passes the array to the plugin's manifest command, `/claude-for-msft-365-install:manifest`, as the `access_policies` key. That command generates the customized add-in manifest XML.